**A pasted log mistaken for a pending result**

A user pastes a log into the chat while a test run is still in progress, or the application forwards someone's message at that moment. A model such as `claude-opus-5-6` sometimes takes that `user` message content for the unfinished call's outcome. Delivering real results exclusively through `tool_result` blocks doesn't rule this out. A deploy, refund, or payment consequently needs a gate in application code, independent of how Claude interprets the text. The caution applies to async tools on the Claude Messages API.